**Reusing a single-document summarizer for long contracts in Python**

*I already have a function that summarizes one agreement with Claude. Does the long-document version need a rewrite, or different model settings per stage?*

Neither. Anthropic's Python example builds `summarize_long_document()` on top of `summarize_document(text, details_to_extract, model, max_tokens)`, the single-pass function that sends one text to Claude and returns its summary. The wrapper calls it once per chunk:

```python
def chunk_text(text, chunk_size=20000):
    return [text[i : i + chunk_size] for i in range(0, len(text), chunk_size)]


def summarize_long_document(
    text, details_to_extract, model="claude-opus-5-6", max_tokens=16000
):
    chunk_summaries = [
        summarize_document(
            chunk, details_to_extract, model=model, max_tokens=max_tokens
        )
        for chunk in chunk_text(text)
    ]
    # A final request then combines chunk_summaries
```

One pair of settings covers every stage. The `model` argument defaults to `"claude-opus-5-6"` (Claude Opus 5.6) and `max_tokens` defaults to 16000. Both values pass through to each chunk call and to the last call, which merges the chunk summaries.